# How to connect Claude Code to a Team or Enterprise plan

Claude Code is Anthropic's command line tool for working with Claude models from a terminal. It lets you delegate complex coding tasks and still retain transparency and control. Linking it to your organization's Team or Enterprise plan takes three steps.

**Step 1: Confirm access (Enterprise plans only).** Check that your seat includes Claude Code. Team plan members can skip this check. If your organization has a HIPAA-ready Enterprise plan, your seat includes Claude Code, but the HIPAA-ready offering does not cover it.

**Step 2: Download and install Claude Code.** Follow the installation instructions for the environment that you use. If Claude Code is already on your computer, go straight to Step 3.

**Step 3: Authenticate with the Team or Enterprise account.**

1. Open a terminal window and start a Claude Code session:

   ```
   claude
   ```

2. Wait for the prompt, shown during setup or first use, that asks for a login method.
3. Choose "Claude account with subscription". This option routes you to an OAuth prompt, where you grant Claude Code access to the account.
4. Select your Team or Enterprise plan.
5. Click "Authorize".

After you authorize, the subscription is linked to Claude Code. The login method and the plan are two separate selections: the first determines that you sign in with a subscription account, and the second determines which plan Claude Code is connected to.